**How agents might authenticate to MCP servers as themselves or for a user**

An agent connecting to a Model Context Protocol (MCP) server may need to present its own identity, or an identity that a user has delegated to it. MCP's maintainers want one opinionated approach for both cases, drawing on RFC 8693 token exchange, Workload Identity Federation, and ID-JAG, the Identity Assertion JWT Authorization Grant that Enterprise-Managed Authorization uses. Coordination with two IETF working groups, OAuth and WIMSE, is part of the plan. The roadmap of 2026-11-16 calls this deliverable "agent identity and delegation" and assigns it to the Agent Identity Working Group as an intention, not a promise.